**Capturing management quotes word for word**

Four exact quotations from an earnings call are preserved while the transcript is still in Claude's context rather than later. Every slot pairs the copied text with the speaker's name and title and a context note, such as whether the remark came in prepared remarks or Q&A:

```
QUOTE_4: "[exact text from transcript]"
SPEAKER_4: [Name], [Title]
CONTEXT_4: [context]
```

Above the quotes sit the call name, the call's `key_dev_id` identifier, its date and its fiscal quarter. The file holding all this is `/tmp/earnings-preview/transcript-extracts.txt`, specified by `earnings-preview-single`, a skill in the S&P Global plugin in anthropics/financial-services.